Consensus within the Model Context Protocol (MCP) Inspector V2 Working Group is not enough on its own to change the spec. An additive change goes on from group consensus to a further sign-off, and a breaking or fundamental change needs that sign-off plus wider review. Widening the group's scope depends on the same authority. In all three cases the sign-off is Core Maintainer approval.